Rosa directs a food-access nonprofit and has a board meeting where she must explain how mobile pantry visits lead to better household health. She has a slide of bullet points but nothing showing cause and effect. What she lacks is a theory of change: the chain of steps by which a program's activities are supposed to produce its impact.

Claude can draw that chain inline in a chat. Rosa describes her program, asks to see its theory of change with clickable arrows, and asks where the weak links are. Claude lays out connected boxes running from inputs through outcomes to impact. The boxes follow the standard logic model categories. Every arrow between two boxes is clickable, and clicking one brings up a short note naming the assumption that this link depends on.